**Which file to open in the Claude Cookbooks RAG folder**

A developer who has a copy of the anthropics/claude-cookbooks GitHub repository and wants to work with Retrieval Augmented Generation (RAG) will find the relevant material under `capabilities/retrieval_augmented_generation/`. That folder holds Anthropic's guide "Retrieval Augmented Generation with Claude", whose subject is using RAG to give Claude domain-specific knowledge and so enhance its capabilities. The right starting point within the folder depends on the goal.

| Goal | Where to go | What it is |
|---|---|---|
| Learn the technique | `guide.ipynb` | The main tutorial notebook |
| See what the examples and tests draw on | `data/` | Data files for examples and testing |
| Inspect the evaluation code | `evaluation/` | Evaluation scripts that use Promptfoo |
| Run the evaluation | `evaluation/README.md` | The evaluation instructions |

**If RAG with Claude is new to you,** begin with `guide.ipynb`, since the tutorial itself lives in that notebook.

**If you want to look at the inputs,** open `data/`. The same directory serves two purposes, supplying files both for the examples and for testing.

**If your interest is measurement,** go to `evaluation/`. Promptfoo is the tool that the scripts there rely on, and the directions for running them are kept beside the scripts in `evaluation/README.md`. This file is distinct from the `README.md` at the top of the guide's folder, which lists the contents and refers readers onward to the evaluation instructions.

All paths in the table are relative to `capabilities/retrieval_augmented_generation/`, so the notebook's full path in the repository is `capabilities/retrieval_augmented_generation/guide.ipynb`.